Building organizational confidence and uncovering needed adjustments are the two benefits Anthropic expects from starting a COBOL migration small. The suggested first target is one workflow or component, moderately complex and clearly bounded. It is analyzed and documented with AI, planned together with engineers, implemented in increments that are each tested, and then carefully validated. This advice appears in "COBOL Modernization with AI: Breaking the Cost Barrier," where Anthropic states that the method suits COBOL systems whatever their size.